**Getting `too_many_listed_tag_values` from the Claude Admin API. Fix?**

The tag key's list of values is full. In the project tags beta (beta header `ce-project-tags-2026-10-09`), this `400` error code means that the list has reached its limit on active values. An owner can archive values in claude.ai, so ask an owner to archive the ones you no longer use, then try again.

This limit is separate from the limits on tag keys in a request and tags on a project. Breaking those returns a `400` error with no error code, while `too_many_listed_tag_values` appears in `error.details.error_code` and concerns the active values on one key's list.